A junior developer is writing a script to look up where his team's Claude API traces are exported. He pasted the friendly label that everyone uses in chat into the request URL and now wonders whether that is the right value.

The beta endpoint Retrieve a Telemetry Destination identifies a destination by its ID. A telemetry destination is an OpenTelemetry endpoint that receives an organization's spans. The request has exactly one path parameter, `destination_id`, a string that starts with the prefix `tdst_`. The `display_name` is a separate field that comes back in the response.

```bash
curl https://api.anthropic.com/v1/organizations/telemetry_destinations/$DESTINATION_ID \
    -H 'anthropic-version: 2026-10-21' \
    -H "Authorization: Bearer $ANTHROPIC_API_KEY"
```

Before running the command, he sets `DESTINATION_ID` to the `tdst_...` value, and a check for that prefix in his script catches a pasted label early.